**Why a workflow run stops progressing when you leave Claude Code**

Exiting Claude Code, or sending the session to the background, while a dynamic workflow is still working leaves that run waiting: nothing carries it forward automatically. Dynamic workflows are scripts that coordinate many subagents at once, and the runtime tracks each agent's result as a run progresses. Getting an interrupted run moving again takes a relaunch by Claude. That relaunch is a `Workflow` call, and it replays the run using the results already saved.